Ravi, a DevOps administrator, keeps a short list of approved models in the Claude Code configuration on his developers' machines. He was puzzled when the CLI started on a model that wasn't on his list, right after the company's Claude Enterprise default changed.

The list is the `availableModels` setting in `managed-settings.json`. When that list doesn't contain the default model chosen in Organization settings > Models, the Claude CLI bypasses `availableModels` and starts on the selected default model. The exception is when `enforceAvailableModels` is set; then the bypass doesn't happen. For example, if the organization default is Claude Sonnet 4.6 and Ravi's list leaves it out, the CLI still starts on Sonnet 4.6 unless he sets `enforceAvailableModels`. The file applies only to sessions on devices that have it.